Usage is capped even at five times Pro's allowance, so a Claude Max subscriber can still hit a limit. One cap covers a five-hour window, another covers the week across all models, and Fable has its own weekly cap. Anthropic also reserves discretion to add further restrictions, for example monthly or weekly caps or limits on particular models and features, in order to manage capacity and keep access fair. Max comes with no guarantee of uninterrupted service.